After reviewers leave feedback on a PR, the suggested sequence is to make the changes, run reviews targeted at that feedback, verify the fixes and push. Earlier, ahead of creating the PR, all changes are staged and `/pr-review-toolkit:review-pr all` is run, with every critical and important issue addressed and specific reviews repeated to verify. Earlier still, ahead of a commit, `/pr-review-toolkit:review-pr code errors` is run and critical issues are fixed. These three workflow points are proposed by the PR Review Toolkit plugin's `review-pr` command.